Planning and data review fall on opposite sides of a line in one binder design declaration. A team may have the model help plan expression constructs or a binding assay under the statement's results paragraph, but nothing beyond planning fits there. Once assay data needs reviewing and a next round needs designing, the work matches the design-make-test-loop library entry, best declared on reaching that stage. The Binder Gauntlet guide, published in Anthropic's anthropics/life-sciences repository, draws this line for its use case template.